# Worked Example: One Lawyer's Connector Report in `/cold-start-interview`

Suppose a company lawyer installs the litigation-legal plugin from the anthropics/claude-for-legal repository and runs `/cold-start-interview`, the skill that builds the practice profile. She gives her role as `in-house`. Google Drive and Gmail connectors are configured, and Box is absent.

The skill tells Claude to test each connector where it can, using a simple MCP (Model Context Protocol) tool call such as a list or search. Assume the Google Drive call succeeds and Gmail can't be probed. Following the skill's format, the report would read:

> - ✓ Google Drive — connected (tested)
> - ⚪ Gmail — configured but not verified. Open your MCP settings to confirm.
> - ✗ Box — not found. Document pulls will fall back to pasting documents. In Claude Cowork: Settings → Connectors → Add → Box → sign in. In Claude Code: add the Box MCP to your config or via `/mcp`.

Gmail gets ⚪ because ✓ is never given on configuration alone. The Box line names both the manual alternative and the way to connect. The plugin works without Box, but connecting it makes document pulls automatic.

Immediately after this opening, Claude is instructed to write three sections into the plugin config: `## Role`, `## Who's using this` and `## Available integrations`. It also adds `## Outputs`, which carries the work-product header rule per the CLAUDE.md template.

Her role then sends her down the In-house path, which `firm-associate` and `solo` users skip. That path records, once, the frame she triages matters against: her risk calibration, the dispute landscape and how she writes. Every matter intake reads from it. Where reasonable defaults exist they are offered, and she can accept them, edit them or leave them blank to come back to.